After a year of work, Nadia believes the Model Context Protocol (MCP) SDK she co-maintains has outgrown its "experimental" standing. She was about to message a few project members privately and ask for an upgrade.

The MCP SDK tier system has a set route for tier advancement. An SDK's maintainers:

1. Self-assess the SDK against the tier requirements.
2. Open an issue in the modelcontextprotocol/modelcontextprotocol GitHub repository with the supporting evidence.
3. Pass the conformance threshold for the requested tier on the latest stable release. That is 80% for Tier 2 and 100% for Tier 1.
4. Obtain approval from the SDK Working Group.

Passing the tests doesn't promote the SDK by itself. The SDK Working Group makes the final tier assignment and records the decision and its rationale as set out in its charter.